`GONOSUMDB` stops Go from verifying a module against `sum.golang.org`, so it should name trusted hosts only. In a Claude Managed Agents (beta) sandbox with `limited` networking, it handles a module from a host outside Anthropic's well-known list whose version `proxy.golang.org` has cached. Only the checksum lookup fails there, and the agent runs:

```bash
go env -w GONOSUMDB=go.example.com
```

No `allowed_hosts` entry or `GOPRIVATE` value is required for this case. If `GOPRIVATE` is set too, repeat each of its hosts in `GONOSUMDB`.